A legal operations lead is evaluating contract review tools and asks a pointed question: does this one name a concrete deadline for reporting a leak of information, and does it know the ways information can be sent between countries?

The /review-contract skill in the legal plugin of Anthropic's knowledge-work-plugins repository does both in its data protection guidance. It gives 72 hours as the data breach notification timeline for GDPR. For cross-border data transfers, it names three mechanisms for Claude to look for: SCCs, adequacy decisions and binding corporate rules. One caution applies to the plugin as a whole. Its default playbook examples reflect U.S. legal positions and jurisdictions (Delaware, New York, California), so teams under other legal systems must customize the playbook in `.claude/legal.local.md` before relying on the analysis, which is not legal advice.